# Worked example: steering a busy Claude Code session

Priya is running Claude Code v2.1.275 inside tmux, and Claude has started a slow test suite as a Bash command.

She backgrounds it with `Ctrl+B`, pressing twice because she is in tmux. The same key backgrounds running agents. Wanting to check on the shell, she tries `Ctrl+T` and gets Claude's to-do checklist in the status area. That key only toggles the checklist, so she hides it again and runs the command that shows running shells and subagents:

```
/tasks
```

While Claude works, she queues two follow-up messages and spots a mistake in one. Pressing `Up` from the first row of the prompt takes the queued messages back. With nothing queued, `Up` and `Down` (or `Ctrl+P` and `Ctrl+N`) would navigate command history, after first moving the cursor through any input that spans more than one visual row. For an older command she uses `Ctrl+R`, the interactive reverse search.

Later she has another message queued and a draft in the input, and she wants both sent immediately. `Ctrl+Enter` does this from v2.1.275 on, but a terminal that doesn't report extended keys delivers it as plain `Enter`. She chooses `Ctrl+X Ctrl+S`, which works in any terminal. Had the draft been a `!` command in shell mode, the key would only have queued it.

Finally she presses `Ctrl+O` for the transcript viewer. It shows detailed tool usage and execution, with a timestamp and model on each assistant message. The collapsed MCP line `Called slack 3 times` expands, as does a `Message from @<sender>` preview from another of her sessions. In fullscreen rendering, `?` lists the viewer's shortcuts.